# Pre-Flight Checklist: Before Adding Prompt Caching to a Claude API Workload

Run through these items before estimating savings or editing request code.

**Prices**

- [ ] The current Pricing page is open. Multipliers such as cache write rates and the batch discount can change, so remembered values must be confirmed before any savings ceiling (the upper bound on what a lever could save) is computed. At the time of writing, default cache writes cost 1.25x base input, 1-hour cache writes cost 2x, and the batch ceiling is 50% of spend on standard-tier traffic that nobody is waiting on; verify all three.
- [ ] The cache-read rate is the one listed for the model this workload calls. It is a small fraction of base input and varies by model.

**Marker design**

- [ ] Inputs are sorted by stability, separating content that is shared and byte-stable across requests from unique per-request payload, which can never cache.
- [ ] Every `cache_control` marker has a planned position that honors the prefix-match invariant, with no dynamic content above a breakpoint.
- [ ] The layout follows an established breakpoint pattern and has been checked against known anti-patterns. For example, many independent conversations sharing a static prefix call for an explicit breakpoint, since automatic caching only amortizes within one conversation.
- [ ] No marker was added on a guess.

**Measurement spend**

- [ ] The baseline run has an expected cost attached. It exercises the model and is billed like any other traffic.
- [ ] The validation pass for caching, and the pass for each later lever, is costed the same way.
- [ ] Approval exists in one of two forms: explicit sign-off ahead of each run, or a single measurement budget that covers all of them.